**Where each part of an @claude service plugin is found**

Someone looking for a service's full endpoint catalogs, which are read on demand, finds them in `references/`. The connection guide and core operations are in `SKILL.md`, and executable helpers, if the plugin has any, are in `scripts/`. All three sit inside `skills/<service>-api/`. The plugin's name, description and version are recorded in the manifest at `.claude-plugin/plugin.json`. Both paths are relative to the plugin's own `<service>/` directory. CONTRIBUTING.md in anthropics/claude-tag-plugins requires every plugin in that repository to follow this arrangement exactly.